**Setting plugin access for several groups**

To give several groups access to one organization-owned plugin through the Plugins API (Claude Enterprise only), send the writes in sequence instead of in parallel. These are calls such as `POST /v1/organizations/plugins/{plugin_id}/installation_settings/{target}`. Simultaneous installation-setting writes for a single plugin can leave some of them refused, apart from any rate limit. Wait a second or two and resend those safely. They are recognizable by status `503` together with `x-should-retry: true`.